**So here's the odd thing: my embedded Zoom meeting UI shows up fine in the browser, but it never actually gets into the meeting. What usually causes that?**

For the symptom "UI loads but cannot join," the decision tree in the Meeting SDK Web preflight runbook of the partner-built Zoom plugin for Claude points to the values used for the join. The likely causes are a wrong role, ZAK or password field, or invalid meeting data. The ZAK is the credential the runbook lists for host start flows when needed, and the meeting identifiers it names are `meetingNumber` and the password. Review those fields first. The runbook lists this as a separate branch from 401 or signature errors.